Is the goal a smaller bill or more finished tasks? On the Claude API, the answer selects the output-length lever. For a smaller bill, Anthropic measured 39% fewer output tokens, about 13% lower cost, quicker replies and unchanged quality by asking for shorter answers. For more finished tasks, one coding benchmark improved by up to 57 points, though another did not move, and neither latency nor cost per solved task got worse. That second result came from raising `max_tokens`, the output cap, to 64,000, which brings no saving.